On a Kubernetes cluster that hosts a telecom's network-outage assistant, an engineer has started writing custom job manifests to provision tunnel certificates. A colleague reviewing the change asks whether the chart they already install covers this.

It does. When MCP tunnels on Claude Platform (research preview) are deployed with Helm, the chart's hooks and CronJobs run the setup component, the `setup` binary from the `mcp-proxy` image that provisions certificates and the tunnel token. The custom manifests can go.

Two values that the chart passes are worth knowing. For `--output`, it sends `k8s-secret:<release>`, so the outputs land in a Kubernetes secret named after the Helm release instead of the binary's in-pod default, `k8s-secret:mcp-tunnel`. For `--token-version`, it sends `1` as the initial value. That flag is a change-detection string, and a new value makes `setup init` rotate the tunnel token when it runs again.